A platform engineer supports a team whose dictation and **Cloud** tab in the Claude Code VS Code extension fail because the corporate proxy inspects TLS traffic. She needs one recipe for Linux, Windows and remote setups.

With extension version 2.1.307 or later, Claude Code can be pointed at the proxy's certificate. Each developer asks the IT team for the proxy's root CA certificate as a PEM file, then sets `NODE_EXTRA_CA_CERTS` in the `env` block of `~/.claude/settings.json`:

```json
{
  "env": {
    "NODE_EXTRA_CA_CERTS": "/etc/ssl/certs/example-ca.pem"
  }
}
```

The value must be the file's full path, without `~`. Windows users double each backslash, as in `C:\\certs\\example-ca.pem`. When the VS Code window is connected to WSL, an SSH host or a dev container, both the certificate file and the setting belong on that system.